**Q: When I delete a Sentry issue through the API, the deletion is finished by the time the call returns, isn't it?**

Don't count on it. The `sentry-api` skill reference in Anthropic's claude-tag-plugins repository marks the delete as asynchronous. The call is `DELETE /api/0/organizations/{org}/issues/{issue_id}/`, where `{org}` is the organization slug and `{issue_id}` is the issue's numeric ID.

A GET on that same path fetches the one issue:

```
GET /api/0/organizations/{org}/issues/{issue_id}/
```

According to the reference, the response includes `stats` (24h and 30d series), `firstRelease`, `lastRelease`, `activity` and `userReportCount`.